Audio, video, sharing, participant control, chat and recording each have a meeting module in Zoom's Electron Meeting SDK, as mapped by the Zoom plugin for Claude in anthropics/knowledge-work-plugins. In that order the six module names are `zoom_meeting_audio`, `zoom_meeting_video`, `zoom_meeting_share`, `zoom_meeting_participants_ctrl`, `zoom_meeting_chat` and `zoom_meeting_recording`. All six share the `zoom_meeting_` prefix, and the plugin's module map collects them under one heading, "Core meeting controls".